Questioning on the thing a case turns on gets the tightest treatment in a deposition outline. Each question calls for a yes or no answer and fixes a single fact, and the instruction for the run of questions is "Build the box." The template in Anthropic's `/deposition-prep` skill, part of the litigation-legal plugin in the claude-for-legal repository, places these questions in its fifth numbered part and names it the pivot fact sequence.